Marcus, a data engineer, has been inventing his own reference numbers and timestamps for each customer message his service forwards to an agent, just to keep a log of what went through.

The reply from the beta Send Events endpoint in Claude Managed Agents (`POST /v1/sessions/{session_id}/events`) can supply those values. A successful 200 response contains a `data` array of the events that were sent. In the example, a `user.message` comes back with its `content` and `type`, plus an `id` and a `processed_at` timestamp:

```json
{
  "data": [
    {
      "id": "sevt_011CZkZGPp1iBcp4kaQSihUm",
      "content": [
        {
          "text": "Where is my order #1234?",
          "type": "text"
        }
      ],
      "type": "user.message",
      "processed_at": "2026-03-15T10:00:00Z"
    }
  ]
}
```

Marcus can record `id` and `processed_at` from each entry. The array holds the events he sent, so it confirms his input rather than carrying the agent's answer.